**Q: Only need the normalized gene expression out of totalVI, not the proteins. How?**

Unpack the returned pair and throw away its second element. The scvi-tools skill in Anthropic's Bio-Research plugin has a reference on CITE-seq (RNA plus surface protein) analysis with totalVI, and it does exactly this: `get_normalized_expression` returns RNA first and protein second, so the reference assigns the protein output to the throwaway name `_` and saves the RNA values as a layer called `totalVI_normalized`.

```python
rna_normalized, _ = model.get_normalized_expression(
    return_mean=True
)

adata.layers["totalVI_normalized"] = rna_normalized
```

Here `model` is the trained totalVI model and `adata` is the AnnData object that it was set up on.